`/autocompact` in Claude Code on the web was improved in Claude Code 2.1.345 so that the size a user sets is saved for most of that user's later cloud sessions on the same model. In a terminal or VS Code, this needs v2.1.340 or later. Remote Control also gained a Fast mode switch in the model menu at claude.ai/code. The switch is shown in sessions where fast mode is available and requires Claude Code v2.1.340 or later.